A fashion retailer's buyers pull material into claude.ai from linked services. The developer's screening server logs the fabric photos that buyers pick, but shows nothing for supplier notes that sync from Google Drive.

File checks treat those two paths differently. This Inference hooks feature, in beta for Claude Enterprise, lets an organization's AI security server allow or deny uploads before they're stored. For connectors, it covers files that a member attaches from a connector and that are stored as files, such as images. The fabric photos meet both conditions.

The supplier notes don't. Text that syncs from a connected source such as Google Drive isn't checked, or isn't always checked, and the same goes for files that Claude fetches or sends through a connector. The developer should treat a quiet log for those paths as expected and shouldn't report them as screened.